**Twenty-four tools for Wrike**

Twenty-four tools give Claude its reach into a Wrike workspace. Some deal with items and with the comments and attachments on them. Others handle users, the inbox, approvals, workflows, spaces, and custom item types and fields, while a further group covers blueprints and request forms. The full set, from `create_item_comment` at the top of the list to `submit_requestform` at the bottom, belongs to the Wrike plugin in the Claude marketplace.